**A progress bar for context usage at the bottom of Claude Code**

At 47% usage, a ten-block bar has four filled blocks and six empty ones, `▓▓▓▓░░░░░░`, because 47 × 10 / 100 rounds down to 4. A Claude Code status line script can draw such a bar between the model name, shown in square brackets, and the numeric percentage. The number comes from `context_window.used_percentage` in the JSON that Claude Code sends on stdin. This pattern is Claude Code's context window usage example, and its Bash version prints the three parts with one final line:

```bash
echo "[$MODEL] $BAR $PCT%"
```